**Timeline: how k12-lesson-differentiation gets from go-ahead to finished documents**

Anthropic's `k12-lesson-differentiation` skill, kept in the `anthropics/k12-teacher-skills` repository, adapts an existing lesson into one teacher-facing differentiation plan and three student tier documents (below, at and above grade level). Step 5, Output, produces all four in a single turn. The events run in this order.

**The trigger.** Earlier in the conversation the teacher was offered either the full classroom-ready set or a quick draft in chat. A teacher who chose the full set gets Step 5 immediately. A teacher who asked for the draft gets Step 5 in the turn where the draft is approved.

**First read.** Claude is told to read `references/output.md` from start to finish before anything else, because that file holds the hard requirements for the content of every document.

**Second read.** Next comes `references/differentiation-json.md`.

**The baseline.** Claude then writes one complete `differentiation.json`. This file is the common baseline for the whole set, and each output path builds its documents from it. It settles what each document carries and leaves the look of a page open.

**The path check.** Still in the same turn, Claude checks whether its artifact tool can create an artifact from a published type and, if it can, looks at the type list. When Design appears in that list, Claude reads `rendering/claude-artifact.md`. When Design is absent, or no such tool exists, it reads `rendering/docx.md`.

**The build.** All four documents are made before the turn ends, followed by a closing chat message to the teacher.